**Q: I was poking around our Enterprise Frontier Safeguards bucket and there's an `inventory/` prefix I didn't make. Where does it come from?**

It comes from S3 Inventory, which the setup file configures. For customer-owned storage in Enterprise Frontier Safeguards (EFS, beta), the file from the Claude Console turns on daily inventory reports for the `slab/` and `media/` prefixes. Amazon S3 delivers those reports under `inventory/` in the same bucket.

Two further reports cover the same prefixes under `safeguards-data/`, and they land under `safeguards-data/inventory/`. The bucket policy created by the file allows Amazon S3 to deliver the reports, and a lifecycle rule expires inventory reports after 14 days.